**How Resumable Messages (beta) changes `content` in a cut-off response**

With Resumable Messages, a beta in which one turn on the Claude Messages API can span several requests, the response's `content` leaves out the incomplete block. That matters for the manual fix for a `max_tokens` stop, which collects text from `content`, resends it as an assistant message and asks Claude to "continue from where you left off." The collected text can be missing pieces. Such requests follow the Resumable Messages procedure for resuming a turn.